**Debugging notebook: inspecting a Managed Agents session from a Java scratch program**

An inventory agent had called a custom tool named `count_stock`, which the application runs itself, and the goal was to see which events the session held before sending the tool's output.

*Entry 1: choosing the call.* The Java SDK reads session events in two ways. `streamStreaming(session.id())` tails live events over SSE, and `list(session.id()).autoPager()` returns past ones; both sit on `client.beta().sessions().events()`. A client rejoining a running session combines them. This job only looks backward, so the list call was enough.

*Entry 2: the dump.* The polling loop takes three lines and prints every event's type, then the event.

```java
for (var event : client.beta().sessions().events().list(session.id()).autoPager()) {
    System.out.println(event.type() + ": " + event);
}
```

*Entry 3: finding the call.* The event of interest was the `agent.custom_tool_use` event, whose id was `sevt_abc123`. That id is what a result has to reference. Its `evaluated_permission` was checked next: an `ask` would have needed confirming before the tool ran, and a `deny` would have ended the work with no run and no reply.

*Entry 4: the reply.* The call was clear to run. Its output went back in a `BetaManagedAgentsUserCustomToolResultEventParams` event, imported from `com.anthropic.models.beta.sessions.events`.

```java
client.beta().sessions().events().send(session.id(), EventSendParams.builder()
    .addEvent(BetaManagedAgentsUserCustomToolResultEventParams.builder()
        .customToolUseId("sevt_abc123")
        .addTextContent("17 units in stock.")
        .build())
    .build());
```

`customToolUseId` took the tool use event's id, and `addTextContent` took the text that the tool produced.